The Twilio plugin for Claude Code is described in its Claude marketplace listing as helping with user verification and with registration. For verification, it lets developers verify users with OTP (one-time passcodes). For registration, the listing says the plugin helps developers get through two processes, which it names as A2P 10DLC registration and toll-free registration.